**`resumption_token_required`: request shapes that trigger it**

In Resumable Messages, a Claude Platform beta, `resumption_token_required` is the 400 code for a request that lacks a resumption token it needs. It is returned when there is no token and `messages` ends in any of these:

- a server tool call
- a server tool result
- an incomplete `thinking` block

It is also returned on a message thread, when a continue request from a paused response has no token and its `messages` is empty. Send the token to fix it. Without a token in hand, follow the steps for continuing without one.